**How to cap the cost of a Resumable Messages turn**

Resumable Messages, a Claude API beta with the header `resumption-2026-10-08`, lets a paused turn continue through further requests. Because the API bills every request of the turn that it serves, including retries, the amount to control is the sum over the whole turn.

**Step 1: Know which settings do not cap the turn.** Three settings look like budgets but apply to a single request each:

- `max_tokens`
- `server_timeout_minutes`
- `max_uses` on a server tool

A turn made of several requests can go beyond any of these values in total.

**Step 2: Find out who resumes.** Either your own code sends a resuming request after each pause, or the SDK resumes automatically. The control differs between the two.

**Step 3a: If your code resumes every pause, keep a running total.** Choose a limit for the turn. After each response, add its `usage` to the total, and compare the total with the limit before sending the next request. Stop resuming when the limit is reached. Include input in the total as well as output, since earlier output that the model sees on a resuming request is billed as input.

**Step 3b: If the SDK resumes automatically, set its limit.** The SDK has a limit on resuming requests. Set it so that the turn cannot continue through more requests than you intend to pay for.